**Record-type picklist values in Salesforce**

The endpoint below returns an object's picklist values scoped to one record type:

```
GET /ui-api/object-info/{type}/picklist-values/{recordTypeId}
```

It differs from `GET /sobjects/{type}/describe`, which gives the unscoped union of picklist values, without regard to record type. The ID `012000000000000AAA` stands for the master record type and can be used as `{recordTypeId}`. These details appear in the Describe part of the API reference in the `salesforce-api` skill of Anthropic's claude-tag-plugins repository.